**No waiting period after editing a limit**

An organization in Claude for Government gets its very next request admitted once a tenant administrator raises or clears the dollar limit on its spending from the billing account. Tightening works just as fast: if the new amount is below what the organization has already used in the current 5-hour or 7-day window, the next request is refused until that window resets. Both results come from spend cap changes applying immediately.